# Worked example: focusing one review session (Claude Agent SDK, TypeScript)

A team has saved an output style named Code Reviewer. An output style is a set of instructions stored as a file, with user or project scope, that can be reused across projects. It adds to Claude's instructions and may omit the coding instructions, while tool guidance and built-in safety remain.

Today's job is an authentication module, and the review should concentrate on three topics. Editing the saved style would be the wrong move, because the focus matters for a single session.

**Step 1.** Leave Code Reviewer active, through `/config` or settings.

**Step 2.** Call `query()` with the `claude_code` preset, which is the Claude Code CLI's system prompt, and put the focus areas in `append`:

```typescript
import { query } from "@anthropic-ai/claude-agent-sdk";

const messages = [];

for await (const message of query({
  prompt: "Review this authentication module",
  options: {
    systemPrompt: {
      type: "preset",
      preset: "claude_code",
      append: `
        For this review, prioritize:
        - OAuth 2.0 compliance
        - Token storage security
        - Session management
      `
    }
  }
})) {
  messages.push(message);
}
```

**Why it works.** The SDK's customization approaches compose. A persistent layer, either an output style or a CLAUDE.md file, defines long-lived behavior. The `append` text goes on top for the current session and leaves the saved configuration alone. Appending can only add: the text follows the preset, so the preset's tool guidance and built-in safety are still sent.

**Result.** This session has the Code Reviewer persona plus the OAuth, token storage and session management priorities. The style's file is the same afterwards, and a later session that omits this `append` text starts without those priorities.

The Python spelling of the same option is `system_prompt={"type": "preset", "preset": "claude_code", "append": "..."}`.